**Five forecast periods from two weather service requests**

Getting a forecast from the National Weather Service takes two requests in the Model Context Protocol (MCP) Python weather server. A points lookup for the coordinates returns a forecast address under `properties.forecast`, and a second request to that address returns the periods, of which just the first five are kept. Three checks guard the path: no address, no forecast data and an empty period list each raise `ToolError`, which the client receives as an error result. The tool that does all this is `get_forecast`.

```python
periods = forecast_data["properties"]["periods"][:5]  # Only show next 5 periods
if not periods:
    raise ToolError("No forecast periods available.")
```